**Q: We assemble Claude API requests from user settings and chat history, and now and then one bounces as a Bad Request. What should we check on our side before sending?**

Validate the request structure first, with three checks:

- `model` is a valid model ID.
- `max_tokens` is a positive integer.
- The `messages` array is non-empty.

All three parameters are required, so a missing one also causes the 400 `invalid_request_error`. In a setup like yours, make sure a `max_tokens` setting stored as text is converted to an integer, because a string where an integer is expected is rejected. If you trim chat history, confirm that at least one message remains. A 400 is not retryable, so a request that fails these checks has to be fixed before it can succeed.